**Two strings and an array: optional headers when retrieving a skill**

A request that fetches a skill from the Claude API can carry two optional string headers and one optional array header. The strings are `anthropic-version` and `anthropic-workspace-id`. The array is `anthropic-beta`, and its items are `AnthropicBeta` values. These three make up the header list of the beta Get Skill endpoint, `GET /v1/skills/{skill_id}`, and none of them is marked as required.